A running result, in async tools on the Claude Messages API, is a `tool_result` block with `status: "running"`. Sending one leaves the tool call open, so more results for that call can follow. Its counterpart is the final result, which is any other `tool_result` block, and which ends the call. Async tools, supported on select models such as Claude Opus 5.5, use this pair so an application can answer a slow call immediately and deliver the outcome later.